**What `get_complete_response` returns**

`get_complete_response`, a Python continuation helper for the Claude Messages API, returns the text it has concatenated. Only the `max_tokens` stop reason makes it ask for more, and any other value breaks the loop. Running out of `max_attempts` also returns the accumulated text, which may still be incomplete. With Resumable Messages (beta) enabled, it can lose text.

```python
def get_complete_response(client, prompt, max_attempts=3):
    messages = [{"role": "user", "content": prompt}]
    full_response = ""
    for _ in range(max_attempts):
        response = client.messages.create(
            model="claude-opus-5-6", messages=messages, max_tokens=4096
        )
        full_response += next(
            (block.text for block in response.content if block.type == "text"), ""
        )
        if response.stop_reason != "max_tokens":
            break
        messages = [
            {"role": "user", "content": prompt},
            {"role": "assistant", "content": full_response},
            {"role": "user", "content": "Please continue from where you left off."},
        ]
    return full_response
```